From his phone, Kwame started two Claude Code sessions on his home machine, one fixing a bug and one rewriting a form. Both changed the same file, and the edits collided.

The cause is how the Remote Control server (`claude remote-control`, which serves local sessions to claude.ai/code and the Claude app) creates sessions. Its `--spawn <mode>` flag has three values:

- `same-dir`, the default when no mode is saved, has sessions share one copy of the files, so their edits can conflict.
- `worktree` gives each on-demand session its own git worktree. It requires a git repository or a `WorktreeCreate` hook.
- `session` serves exactly one session and rejects additional connections. It is set at startup only.

Kwame's project is a git repository, so he runs:

```bash
claude remote-control --spawn worktree
```

Remote Control works on Pro, Max, Ultra, Team, and Enterprise plans, not with API keys.